**My reading is that the query optimizer skill in the MongoDB (Self-Managed MCP) plugin is only meant for when I ask about performance, not for every query. True?**

True. The `mongodb-query-optimizer` skill helps with MongoDB query optimization and indexing, and its description in the Claude marketplace listing says: "Use only when the user asks for optimization or performance". The description gives sample questions that qualify, including "How do I optimize this query?", "How do I index this?" and "Why is this query slow?". Generating a read-only query from natural language is the stated job of another skill in the MongoDB (Self-Managed MCP) plugin, `mongodb-natural-language-querying`.